**Healthy and unhealthy articles compared**

The `/kb-article` skill in the customer-support plugin of Anthropic's knowledge-work-plugins repository drafts knowledge base (KB) articles and sets out practices for writing, linking and maintaining them. Several of those practices can be read as a contrast between an article that meets the standard and one that needs attention.

| Aspect | Meets the skill's standard | Needs attention |
|---|---|---|
| Tone | It is clear, direct and helpful to a frustrated customer searching for an answer. | It doesn't serve that reader. |
| Search | It can be found with the words a customer would type. | Those words don't find it. |
| Accuracy | It is maintained aggressively. | It is wrong. |
| Return links | Articles A and B link to each other only when both are genuinely useful entry points. | B links back to A without meeting that condition, forming a circular link. |
| Impact | It gets traffic and reduces tickets. | It gets no traffic or doesn't reduce tickets. |

The skill treats the accuracy failure as serious, holding that a wrong article is worse than no article. For the impact failure it names two outcomes: the article is improved or it is retired. For a circular link, the advice is to avoid the link from B back to A unless the entry-point condition holds.

One problem can't be seen by examining published articles. The skill says to track what's missing as well, counting every ticket that could have been a KB article as a content gap.